**Is a "batch action" a new response format I need to parse? I already handle parallel tool use.**

Your parser can stay as it is, because the response shape is identical. A batch action in Claude's browser use tool (`browser_toolset_20260801`) is one assistant turn holding several `tool_use` blocks. A search might arrive as `left_click` on `ref_3`, then `type` with `{"text": "install"}`, then `key` with `{"text": "Enter"}`.

Execution is what changes. You run the blocks in the order they appear rather than concurrently, and you stop at the first failure. The search shows why: typing depends on the click having worked. Calls after a failure aren't run, yet each still gets a result with `is_error: true` and the text `Not executed: an earlier action in this turn failed.`